**How to report a Claude response to Anthropic**

Anthropic states that it is committed to user safety across its products, and Claude includes a reporting tool that sits on the responses themselves.

1. Find the response from Claude that you want to report.
2. Click the "thumbs down" button on that response. The click begins the reporting process.

**Other ways to report content.** The thumbs down button is one route among several. Anthropic offers additional reporting options, and the link to them is in the Claude Help Center article titled "Report a Concern: Australian DIS Standard compliance", under the heading "How to report content to us".

**Making a complaint.** Under the same heading you will find a separate link for complaints to Anthropic. Use it to complain about harmful material or about other aspects of the online safety standards.

**Taking a matter to the Australian regulator.** All three routes above lead to Anthropic. A matter can also be referred to the eSafety Commissioner, which is the Australian Government's independent online safety regulator. To do this, open the same Help Center article, go to "How to refer a matter to the eSafety Commissioner", and follow the instructions linked there.

Of these routes, the thumbs down button is the one you use inside Claude, while the additional reporting options, the complaint link and the referral instructions are all reached through the Help Center article.